A newly hired associate at a buyout fund is handed a subscription software company to evaluate and wants to know whether its customers are worth what it spends to win them. The unit-economics skill, part of the private-equity vertical plugin in Anthropic's GitHub repository anthropics/financial-services, is built for this work. It analyzes unit economics for private equity targets, covering cohorts of annual recurring revenue (ARR), customer lifetime value against customer acquisition cost (LTV/CAC), net retention, payback periods, revenue quality and the margin waterfall. Its description calls it essential for software/SaaS, recurring revenue and subscription businesses.

The associate can reach it by using one of its trigger phrases: "unit economics", "cohort analysis", "ARR analysis", "LTV CAC", "net retention", "revenue quality" or "customer economics". The repository notes that such output is draft analyst work for review by a qualified professional, not investment advice.